**Q: We have a noisy advisory bot that fails on lots of PRs. Will project-artifact mark all of those as blocked on CI?**

It shouldn't. The project-artifact skill, which builds a status page for PR-driven projects in Claude Code, defines a PR's gating CI state as the output of this command:

```bash
gh pr checks <n> --repo <repo> --required
```

Only required checks decide whether CI gates the PR. Failures from advisory bots don't count as blockers, and the skill tells Claude to mention them only when they call for an action. A failing advisory bot that needs nothing from anyone is left off the page.